**I'm fairly new and a bit lost: there seem to be three ways to get Claude on AWS. For the discount on retrying a refused request, do they want the same beta header?**

Partly. That discount is fallback credit, in beta on the Messages API: the refusal returns a token, and a retry on another model that carries it costs less. All three AWS offerings accept `fallback-credit-2026-07-01` or `fallback-credit-2026-06-01`. For Amazon Bedrock and Amazon Bedrock (bedrock-runtime), those two are the whole list. Claude Platform on AWS is the one with more choice, since `server-side-fallback-2026-07-01` or `server-side-fallback-2026-06-01` also satisfies the requirement there. A retry built on `fallback-credit-2026-07-01`, sent on the first request and the retry, fits all three.